Tomás maintains a warehouse system whose rewritten module is tested against saved outputs from the old program. One morning a teammate has moved those saved files, and he asks what the tests should do when they find nothing to compare against.

Under the `modernize-transform` command of the code-modernization plugin, a comparison test must fail, never skip, when its legacy oracle or fixture is missing. The oracle is the legacy reference that supplies the expected answer, and a fixture is recorded data such as a golden-master output. Skipping is ruled out because a suite that is green only because everything skipped is not green. If the oracle was unreachable, Claude is told to fix that problem and not to report the suite as passing. For Tomás, the moved files should therefore turn the comparison tests red until they are restored.